`anthropic-version` is a request header accepted by the Get RBAC Group endpoint of the Claude API, which retrieves an RBAC (role-based access control) Group by ID. The header's value is a string, and sending it is optional. The reference example sets it to `2026-10-21`, passed to curl as follows:

```bash
-H 'anthropic-version: 2026-10-21'
```

Get RBAC Group is a beta organization endpoint, restricted to Claude Enterprise organizations.